Context editing provides a way to selectively remove context that has become stale or irrelevant, such as old tool results or thinking blocks. Anthropic's April 2026 agent harness article describes it as the inverse of skills. With skills, whose short descriptions are pre-loaded and whose full contents are read when a task calls for them, Claude has the freedom to assemble its own context window. Context editing takes material back out.